**Worked example: which OpenTelemetry settings does each Anthropic client use?**

Suppose a Python process has a registered tracer provider (the OpenTelemetry object that creates spans), a second provider named `other_provider`, and these variables:

```bash
ANTHROPIC_OPEN_TELEMETRY_TRACES_CONTENT_MODE=content
ANTHROPIC_OPEN_TELEMETRY_PROPAGATION=false
```

It builds four Anthropic SDK clients:

```python
a = Anthropic()
b = Anthropic(open_telemetry={"tracer_provider": other_provider})
c = Anthropic(open_telemetry=False)
d = b.with_options(
    open_telemetry={**b.open_telemetry, "conversation_id": "conv_42"}
)
```

**Client `a`** passes no option, so the environment applies. Its spans include prompts and responses and go to the registered provider, which is the default destination. Its requests carry no trace context or baggage headers from the SDK.

**Client `b`** sends spans to `other_provider`. Passing `open_telemetry` overrode the `ANTHROPIC_OPEN_TELEMETRY*` variables as a group, nested keys too, so whatever it left out uses the default. Content mode is back to `metadata_only`, and propagation is on again, although both variables are still set.

**Client `c`** emits no SDK spans. This form is useful when a different library already traces the SDK, and it turns spans off for that one client.

**Client `d`** is a copy of `b`, because `with_options()` returns a copy. That method swaps out the entire `open_telemetry` option, which is why the code unpacks `b.open_telemetry` before adding the ID. The copy keeps `other_provider` and writes `conv_42` to `gen_ai.conversation.id`, linking its calls into one conversation.

The override seen in `b` also holds for `openTelemetry` in TypeScript, Java and PHP, `OpenTelemetry` in C#, `option.With…()` in Go and `.open_telemetry()` in Rust.